`rendered.yaml` is the file that `helm template` produces from the Claude Enterprise MCP tunnel chart, and you review it before installing. During that review, check each `image` entry: it should have a digest that you verified. If you built an image on top of a verified one for a forward proxy, that image has your own digest instead.